HIPAA readiness and Enterprise Frontier Safeguards (EFS, in beta) can't coexist in one organization on Claude Models on Google Cloud (Anthropic managed). EFS access is granted only after the organization accepts the terms and Anthropic holds a record that it doesn't process protected health information (PHI), and that record rules out HIPAA readiness. When the Verification Portal asks about PHI, follow its prompts. When it doesn't ask, the Anthropic account team adds the record on request. A company with both a Business Associate Agreement and Legacy Zero Data Retention uses a new organization and doesn't make this confirmation for its current one.